A plant data clerk changed the export layout last month and wants to tell from each morning report how repaired parts were treated. The Claude for Manufacturing daily-production-report skill tells Claude to state the quality convention on every run, as one line under the table. When the export has a rework column, the line reads: *quality = good ÷ (good + scrap + rework), first-pass yield.* When it has none, the line reads: *quality = good ÷ (good + scrap); no rework column, so first-pass yield could not be applied.* The caveat belongs to the second case only. The skill says that printing "no rework column" against an export that has one is a false statement about the plant's data.